**Checking the prompt cache when resuming a Claude Code session**

A resumed or forked conversation may have lost its cached prompt, either because the last response is older than the session's prompt cache lifetime or because a compaction afterward replaced what was cached. Claude Code v2.1.251 and later signals either case to `SessionStart` hooks by setting `prompt_cache_likely_expired` to `true`, provided the transcript contains a response from Claude. The estimated US dollar price of writing the re-sent `context_tokens` to the cache on the session's model, response not included, arrives as `estimated_cache_write_usd`.